**Detecting a cloud session from a Claude Code hook or setup script**

A hook or setup script sometimes needs to know if Claude Code is running as a cloud session, for example to perform a step only there. No manual flag is needed, because cloud sessions automatically carry an environment variable holding the value `true`. The script compares against that value, and the variable to check is `CLAUDE_CODE_REMOTE`. Printing it in Bash shows `true` inside a cloud session:

```bash
echo $CLAUDE_CODE_REMOTE
```